Where the tool settings sit tells you which version of the beta MCP connector a Claude Messages API request was written for. The connector links the API to remote Model Context Protocol (MCP) servers. If the settings are nested inside a server definition, as below, the request follows a deprecated format and should be migrated to the `mcp-client-2025-11-20` beta header.

```json
{
  "type": "url",
  "url": "https://mcp.example.com/sse",
  "name": "example-mcp",
  "tool_configuration": {
    "enabled": true,
    "allowed_tools": ["tool1", "tool2"]
  }
}
```

That nested `tool_configuration` object inside an `mcp_servers` entry belongs to the deprecated header `mcp-client-2025-04-04`.